Repository skills, which Claude Managed Agents (beta) discovers in a GitHub repository mounted on a session, work alongside skills attached through the agent's `skills` array. A name collision removes nothing. If a repository skill has the same name as an attached skill, or as a skill from another mounted repository, both remain available, and the agent receives each one with its own path.